Logging a tool call and acting on it draw on different parts of the same content block in the Anthropic Go SDK. For a log line, the tool's `Name` and `json.Marshal(block.Input)` are enough. For execution, the raw JSON arguments go into a struct:

```go
switch variant := block.AsAny().(type) {
case anthropic.ToolUseBlock:
	var input struct {
		Location string `json:"location"`
	}
	err := json.Unmarshal([]byte(variant.JSON.Input.Raw()), &input)
	if err != nil {
		panic(err)
	}
}
```

The switch is there because a Claude API response may also include `anthropic.TextBlock` content beside each `anthropic.ToolUseBlock`.